**`user.tool_confirmation` event**

`user.tool_confirmation` is the event that a Claude Managed Agents client sends to answer a tool call that needs approval. Its `tool_use_id` holds the ID of the tool-use event being answered, and its `result` is either `"allow"` or `"deny"`. With the Python SDK, the client delivers it through `client.beta.sessions.events.send`. In this example, `call` is the tool-use event that is waiting for the decision.

```python
reply = {"type": "user.tool_confirmation", "tool_use_id": call.id, "result": "allow"}
client.beta.sessions.events.send(session.id, events=[reply])
```